**Finding every message a turn answered**

One Claude Code turn can answer several of your messages: some merged because they were sent close together, others picked up as regular messages while the turn was underway. A single identifier can't describe that, so TypeScript Agent SDK v0.3.259 and later provide a list of up to 64 `uuid` values. You find it on the result, which gains mid-turn pickups, and on any reply frame bearing the singular `user_message_uuid`, whose value is always among the entries. The list is called `user_message_uuids`.